**Paying for a linked customer's request yourself**

A product that has linked a customer's Claude organization through Linked billing (beta, Claude API) can still cover some requests at its own cost, because the payer is chosen per request. To absorb the cost, keep identifying the customer by their user profile ID in the `anthropic-user-profile-id` header. Then pick one of two forms: send no `billing_policy` at all, or send it with `bill_to` set to `"self"`, as in this body field:

```json
"billing_policy": {"type": "billing_policy", "bill_to": "self"}
```